`background_tasks`, as seen by Stop and SubagentStop hooks in Claude Code, labels a Monitor's script differently from version 2.1.329 onward. Such a script is now listed as `monitor`, where earlier versions listed it as `shell`. The change applies to both of those hook types.